**Why token counts look low when an Agent SDK agent uses subagents**

Token totals that fall short once subagents are involved can come from reading `usage` on the Claude Agent SDK result message. That field never adds tokens consumed inside subagents and reflects the top-level agent loop alone. Two other result fields do take in subagent requests: the estimated cost in `total_cost_usd`, and a per-model breakdown. For an account of tokens across the agent and all its subagents, read that breakdown, which is `modelUsage` in TypeScript and `model_usage` in Python.